**Q: What happens in Claude Code if a plugin marketplace picks a name that looks like one of the reserved ones? And what if I added it a while back?**

Claude Code 2.1.280 covered both cases. A plugin marketplace whose name imitates a reserved marketplace name is refused when you try to add it. Having added it earlier gives it no exemption: a marketplace with an imitating name that was already added stops loading. If one of your marketplaces quit loading after you moved to 2.1.280, a name that resembles a reserved marketplace name is one cause to check.